Getting a project made in Claude onto the web, and operating it once it is live, is the purpose of one plugin in the Claude marketplace. That plugin provides hosting in Canada along with access to logs, errors and builds. It is called Nimbus Land, and it handles both stages: the initial deployment and the running of the app afterward.